To attach the command `echo Running bash command...` to the `Bash` tool as a pre-execution hook, the README of `anthropics/claude-code-base-action` (the Claude Code Base Action for GitHub Actions) nests several levels of JSON in the `settings` input. Innermost is an object with `"type": "command"` and the `command` text. That object is listed in a `hooks` array next to a `matcher` of `"Bash"`. The whole entry goes in an array under the top-level `hooks` key, named `PreToolUse`.

```yaml
settings: |
  {
    "hooks": {
      "PreToolUse": [{
        "matcher": "Bash",
        "hooks": [{
          "type": "command",
          "command": "echo Running bash command..."
        }]
      }]
    }
  }
```